**`/pdf-viewer:fill-form`**

`/pdf-viewer:fill-form` is one of the commands in the PDF Viewer plugin, which Anthropic publishes in its GitHub repository anthropics/knowledge-work-plugins. Its description reads "Fill PDF form fields interactively with live visual feedback". The command has Claude help a user complete a fillable PDF form in a live viewer, where the user watches each field as it is filled. Its one argument is optional and points to the PDF:

```
argument-hint: "[path-or-url]"
```